Claude Tag read-only mode allows three actions that can set up a channel as a side effect, which makes the channel appear in the Claude Tag API's list of channels. They are using Claude in the channel for the first time, saving an allowed setting on the channel, and adding Claude to the channel in Slack, unless Claude is off there. The Claude Tag API is a beta available to Claude Enterprise organizations only.